**Can you walk me through the life of one call to a tool I wrote myself for Claude Managed Agents? And does the session always stop and wait for me?**

A tool that you define is a custom tool, and your application executes it, not Anthropic. A call goes through three steps.

First, the session emits an `agent.custom_tool_use` event that carries the tool's inputs. Second, your application reads the event's `evaluated_permission`, sends a `user.tool_confirmation` if the value is `ask`, runs the tool if the call is permitted, and returns the output in a `user.custom_tool_result` event. Third, the session continues once every blocking call is resolved.

It doesn't always stop. With async tools, the session can stay `running` while calls are still open.